Three changes to a Slack channel call for a review of the Google Cloud settings used by Claude Tag: deleting and recreating it, sharing it with another workspace in your Enterprise Grid, and ending that sharing. Any attribute condition, IAM grant or VPC Service Controls rule that names the channel's agent (Claude's identity there) must be updated if the subject has moved. The cause is the agent ID, which is new after a recreation and can change when sharing starts or stops.